Read access to data kept under Enterprise Frontier Safeguards (EFS, beta) is limited. On Claude Models on Google Cloud (Anthropic managed), workspaces that retain data may hold copies of API requests and responses, yet your team can open a copy only under one of two conditions. Either you have connected **Safety Case and Transcript storage**, or Anthropic has flagged that copy for your review.